The operations manager of a newsroom wants to undo one custom Claude setting on a Slack channel so that it falls back to the level above, without disturbing anything else. Update Slack Channel, a Claude Tag endpoint in Anthropic's beta API, changes the settings a channel stores:

```
POST /v1/organizations/claude_tag/slack_channels/{id}
```

The update is partial. Any setting the manager leaves out stays as it was, and the one sent as null is cleared, after which the channel inherits it. Should the API refuse even one value, none of the settings in that request is stored. This works for channels, but not for a group direct message, which takes no settings and returns 400.